**Q: What do I need to give Claude to turn one page into several versions?**

Three things are required when you adapt a page in Claude Cowork with Claude Opus 5.5:

1. The page itself, as a photo, a scan or a PDF.
2. The standards or learning objectives that the materials should map to.
3. Your rules for each version, written in the prompt: how many versions you want, what changes between them, and what stays the same.

For a science lesson, the rules might say three one-page handouts, with vocabulary and sentence length changing by reading level while the concepts and the standard stay identical across all of them.